To have a metrics write-up from Claude Cowork quote figures that match the team's dashboards, let Claude query the underlying metrics tables itself. The Databricks connector provides that direct access. Amplitude can be connected too, since each tool that Claude is meant to use gets its own connector. The user decides what permissions and access Claude receives.